**The `strict` flag and where it goes**

`"strict": true` enables strict tool use, the Messages API feature that makes Claude's tool input match the tool's schema. The flag belongs at the top level of the tool definition, next to `name`, `description` and `input_schema`, and it does not go inside the schema. It also requires a companion setting: every object in the schema must have `"additionalProperties": false`.

```json
{
  "name": "queue_stamp_request",
  "description": "Queues a drawing set for a professional engineer's stamp.",
  "strict": true,
  "input_schema": {
    "type": "object",
    "properties": {
      "drawing_set_id": {"type": "string"},
      "revision": {"type": "integer"}
    },
    "required": ["drawing_set_id", "revision"],
    "additionalProperties": false
  }
}
```